After a routine dependency update, Lena's nightly sync job can no longer match Claude user profiles to rows in her customer database. The job uses the beta user profiles resource in the Anthropic Python SDK and reads an identifier and an onboarding date from the top level of each profile.

The cause is version 2.18.0 (2026-12-07), which removed three fields from beta user profiles. Each has a replacement:

| Removed | Use instead |
|---|---|
| `trust_grants` | `programs` |
| `external_id` | `external_user_details.reference_id` |
| `external_user_onboarded_at` | `external_user_details.onboarded_at` |

The type for `trust_grants` was removed along with the field, so any import or annotation that names it has to go too. Lena changes her matching key to `external_user_details.reference_id` and reads the date from `external_user_details.onboarded_at`.